**Q: What does Shift+Tab do on a Claude Code file permission prompt? It seems to do two different things.**

It does, depending on the state of the prompt. In the `Confirmation` keybinding context, which covers permission and confirmation dialogs, Shift+Tab is the default key for `confirm:cycleMode`.

When a comment field is open on a file permission prompt, the action closes that field. When no field is open, it selects the option that allows the action for the rest of the session. That second behavior depends on the permission prompt offering such an option.

In the main chat input, Shift+Tab is bound to a different action, `chat:cycleMode`, which cycles permission modes. To remap the dialog behavior, bind `confirm:cycleMode` under `"context": "Confirmation"` in `~/.claude/keybindings.json`.